Kwame runs a derivatives desk and follows crypto contracts that are agreed now and tied to a later price. He asks a junior colleague how deep a Claude add-on goes in that market.

The colleague points to the CoinDesk Data & Indices Connector for Claude, which has nine futures tools, its largest group:

```
fetch_futures_instruments
fetch_futures_tick
fetch_futures_ohlcv
fetch_futures_oi_tick
fetch_futures_oi_ohlcv
fetch_futures_fr_tick
fetch_futures_fr_ohlcv
fetch_futures_orderbook
fetch_futures_trades
```

The names follow a pattern. The `tick` and `ohlcv` pair appears three times: once alone, once with `oi` and once with `fr`. The remaining three tools end in `instruments`, `orderbook` and `trades`. The connector's marketplace listing says its data includes funding rates, open interest, orderbook depth and trade history across leading exchanges, so Kwame can check those stated categories against what his desk monitors.